A warehouse software team has six tools for its inventory assistant, each with three fields that may be empty. Wen checked every tool separately, found each one small, and assumed he could have the Claude Messages API enforce all six schemas in one request.

The limits on strict tool use, the `strict: true` flag that holds Claude's input to a tool's schema, add up across the whole request. As of October 2026, one request can hold:

- at most 20 strict tools
- at most 24 optional parameters across those tools
- at most 16 parameters that use `anyOf` or a type array

A nullable field such as Python's `str | None` generates that last kind. Wen's six tools are well under 20, but six times three nullable fields is 18, two over the limit of 16. He has to cut nullable fields or send fewer strict tools in the request.